**Decision guide: diagnosing a Zoom REST-and-webhook integration**

The partner-built Zoom plugin for Claude pairs common failures with causes and fixes in its "Meeting Details with Event Subscription" guide. The first question is which side failed: a REST call that the application made, or a webhook, meaning an event message that Zoom sends to the application.

**If a REST call failed, read the HTTP status.**

- *404 on GET /meetings.* The cause given is an invalid meeting ID. Verify that the meeting ID exists.
- *401 on an API call.* The token has expired, and the fix is to refresh the access token.
- *429.* The call was rate limited. The guide's sample retry code waits and then tries again.

Inside the retry loop of that sample, where `attempt` counts tries and `maxRetries` is the limit, the last two cases look like this:

```javascript
if (error.response?.status === 429) {
  // Rate limited - wait and retry
  const retryAfter = error.response.headers['retry-after'] || 1;
  await new Promise(r => setTimeout(r, retryAfter * 1000));
  continue;
}
if (error.response?.status === 401 && attempt < maxRetries) {
  // Token expired - refresh and retry
  await refreshAccessToken();
  continue;
}
```

The wait lasts as many seconds as the `retry-after` header states, or 1 second when the header is absent. The token refresh happens only while `attempt` is below `maxRetries`.

**If the trouble is with webhooks, ask whether they arrive.**

- *They arrive, but the signature is invalid.* Either the secret is wrong or the payload was modified. Verify that WEBHOOK_SECRET matches the app configuration.
- *Events are missing.* The guide attributes this to a subscription that is not active. Check Event Subscriptions in the Zoom Marketplace.